**Will a better prompt fill in my empty `scores` object?**

*`scores` is supposed to map subjects to grades, but `claude-sonnet-5-5` hands back `{}`. I've rewritten the prompt four times. What wording works?*

Change the schema instead. When Claude structured outputs returns a field as an empty object, on `claude-sonnet-5-5` or another supported model, the fix depends on whether you know the object's keys ahead of time.

If you do, list them in the schema: for a fixed set of subjects, declare `math`, `history`, and the rest as properties of `scores`. If the keys vary from input to input and you can't list them, use an array. Here, that could be an array of items that each hold a subject and its grade.